**Default context window for unrecognized model IDs in Claude Code**

Claude Code's default context window for an unrecognized model ID is 1M tokens, and that default has applied since v2.1.323. An unrecognized ID is one Claude Code doesn't know, such as an alias defined by an LLM gateway. The assumption holds for every connection method: the Amazon Bedrock or Google Cloud's Agent Platform format, the Anthropic Messages format, and Claude apps gateway sign-in. When the model behind the ID has a different window, a client-side setting lets you declare the real window for that gateway or custom model ID.